# Customizing Claude Code: instructions, memory, skills, and hooks

Four features adapt Claude Code, Anthropic's agentic coding tool, to a particular project. They differ in who creates them and in what they do.

**`CLAUDE.md`** is a markdown file that you add to the project root. Claude Code reads it at the start of every session, so it is the place for coding standards, architecture decisions, preferred libraries, and review checklists. Some repositories already contain an `AGENTS.md` written for other coding agents, and Claude Code can read that file in place of a `CLAUDE.md`.

**Auto memory** also carries knowledge from one session to the next, but its author is Claude. Claude builds it while working and saves what it learns across sessions, and you write nothing.

**Skills** package repeatable workflows that a team can share. A pull request review might become `/review-pr`, and a staging deployment might become `/deploy-staging`.

**Hooks** run shell commands before or after Claude Code actions. Auto-formatting after every file edit is one use, and running lint before a commit is another.

| Need | Feature |
| - | - |
| State the project's preferred libraries at the start of every session | `CLAUDE.md` |
| Keep learnings between sessions without writing them down | Auto memory |
| Share a review or deployment workflow with teammates | Skill |
| Run a formatter whenever a file is edited | Hook |

One project can use several of these for a single concern such as code style. The coding standards are written in `CLAUDE.md`, a hook formats each edited file, and a `/review-pr` skill gives the team a shared review workflow.